**A conversation while the eval is still running**

Two engineers are tuning a Claude-powered app with the `/claude-api hillclimb` loop, in which each round makes a change and reruns the complete eval. Variant v3 is partway through its cases.

*"The scores so far look better than v2's. Can I tell the team that v3 wins?"*

"Wait until every case has landed. A partial read can show a gain that turns into a loss when the batch ends, and the reverse happens too."

*"They asked for something now."*

"Then give the figure with an `N/total` flag, cases finished over cases in the set, so nobody takes it for the round's score."

*"Train is up a lot. Once the run ends, does v3 go into `best`?"*

"Only if its test score beats the one recorded as `best` in `_state.json`. Train cases are the ones we read while deciding what to change, so test is what picks the leader. The round number in that file goes up either way."

*"I also ran some held-out cases that I wrote privately. The numbers are in my run log."*

"If you plan to report them, the cases and their raw results belong in the recorded `vN/` layout, the per-variant directory. A log on its own isn't enough. We're also on a remote session that won't last, so copy the round's directory to storage that outlives it."

*"What do I post when it's finished?"*

"Start with one line that names the variant, shows how test moved and states the change:"

```
v3 test 0.71 -> 0.74, change: <one line>
```